**`CLAUDE_CODE_MCP_STARTUP_WAIT_MS` set to `0`: exceptions**

`CLAUDE_CODE_MCP_STARTUP_WAIT_MS`, passed through `env` in the Claude Agent SDK for TypeScript, bounds the first turn's wait for MCP servers that are still connecting, and `0` disables the wait. Version 0.3.284 added an exception. The first turn still waits up to 2 seconds for connecting servers that are named in `allowedTools` or by an `mcp_tool` hook, even with the variable at `0`.

```ts
env: { CLAUDE_CODE_MCP_STARTUP_WAIT_MS: '0' }
```